Auto, the beta model router in Claude Enterprise, becomes the default once an admin turns it on, either for the whole organization or for chosen custom roles. Enabling it also overrides any model and effort limits on Haiku 5.5, Sonnet 5.5, and Opus 5.5 in the unified Claude experience. Admins who have such limits in place should know that Auto takes precedence over them.